A developer of a home-brewing coach runs agent sandboxes on his own server and assumes each conversation vanishes once the session stops. He wrote no cleanup job, reasoning that self-hosting leaves nothing behind.

That assumption is wrong for Claude Managed Agents (beta on the Claude API). Sessions are stateful resources, and their transcripts persist until you delete them. If he wants old brewing conversations gone, he has to delete them himself.

The same point shows up in the feature's eligibility for zero data retention (ZDR). Claude Managed Agents, including memory stores in self-hosted sandboxes (the stores that keep an agent's memories between sessions), is not eligible for ZDR. There is one exception: self-hosted Managed Agents under Legacy ZDR. Running the sandbox on your own hardware does not by itself bring the feature under ZDR outside that exception.